The team behind an enterprise search product is writing tooltips for four switches on its customer admin page. Each switch mirrors something the API reports about an approved customer, and nobody is sure what the keys mean.

Those keys are the Enterprise Frontier Safeguards (EFS) features in `programs.efs.features`, read by retrieving a user profile on Claude Platform with `GET /v1/user_profiles/{id}`. Each one names something the customer's traffic may use:

* `data_retention_exemption`: models that normally require data retention.
* `cmek`: an encryption key held by the platform or the customer.
* `storage`: a bucket held by the platform or the customer.
* `human_review_exemption`: a workspace with Anthropic Human Review turned off.

Every feature has a `status` of `active` or `inactive`. The admin page can show a switch as available when its feature is `active` and use these descriptions as the tooltip text.